A fashion label's developer wants the company's transcript browser to mirror what people see in their PowerPoint add-in: when a designer discards a Claude conversation there, it should disappear from the browser too.

The Compliance API for Claude Enterprise offers no signal for this. Conversations in Claude for Microsoft 365, and in the Claude add-ins for Google Docs, Google Sheets and Google Slides, are returned as local sessions. Deleting one in the add-in occurs only on the client, so the API does not reflect it. Local session objects have no `deleted_at` field, and `GET /v1/compliance/apps/sessions/local` keeps listing the session until retention removes it.

The mirroring feature cannot be built from this data. The browser can instead tell its users that entries may include conversations already discarded in the add-in, and it should not read a session's later disappearance as a user deletion.